A nonprofit runs Claude Desktop on a tight token allowance. Its part-time administrator, Ruth, sees usage creep up after an update, while staff notice that small asides from their conversations are being remembered.

Both observations fit one change. For third-party (3P) deployments, Claude Desktop v20.24353.0 (2027-01-05) changed memory in the Claude tab: after Claude has answered, it goes over the conversation again to save what users mentioned in passing. That second pass uses more of the organization's tokens.

If Ruth decides that the tokens matter more, she can add `mcp__memory` to `disabledBuiltinTools`. The entry turns memory off in the Claude tab as a whole, so she should tell staff what they would be giving up before she adds it.